**Sending back the output of several tools at once (Claude API, Python)**

After running two tools requested in one reply from `claude-opus-5-6`, your code returns both outputs in the same turn. Splitting them across separate user messages is the wrong shape: collect everything first, then add one `user` entry. Within that entry, every call is answered by a dedicated block that quotes the call's `id`, and that block type is `tool_result`. In the Python example, `first` and `second` are the two `tool_use` blocks, and `result_1` and `result_2` are their output dicts.

```python
messages.append({"role": "assistant", "content": response.content})
messages.append(
    {
        "role": "user",
        "content": [
            {
                "type": "tool_result",
                "tool_use_id": first.id,
                "content": json.dumps(result_1),
            },
            {
                "type": "tool_result",
                "tool_use_id": second.id,
                "content": json.dumps(result_2),
            },
        ],
    }
)
```